**A project skill that vanished after growing too large**

Ingrid, a technical writer, keeps a style-checking skill in her documentation project. Over time she pasted the company's whole glossary into the frontmatter, the block at the top of the skill's file. After updating Claude Code, she found that the skill was no longer available.

Claude Code 2.1.340 (December 8, 2026) changed skills, commands and agents from a project or plugin to not load if the frontmatter at the top of their file is over 64 KB. To find the culprit, Ingrid runs:

```text
/status
```

`/status` names the file. She then trims its frontmatter so that it is no longer over 64 KB. The limit is on the frontmatter, and it applies equally to a command or agent that comes from a project or plugin.